**`client.beta().compliance().review().cases()` in the Anthropic Rust SDK**

`client.beta().compliance().review().cases()` is the Anthropic Rust SDK's beta accessor for compliance review cases. It carries three methods. `retrieve` fetches one case by its ID, `list` fetches a page of cases, and `respond` posts a response to a given case. Awaiting `list` produces `Page<BetaComplianceReviewCase>`, whereas `retrieve` and `respond` each produce one `BetaComplianceReviewCase`.

```text
retrieve(CaseRetrieveParams)  GET  /v1/compliance/review/cases/{case_id}
list(CaseListParams)          GET  /v1/compliance/review/cases
respond(CaseRespondParams)    POST /v1/compliance/review/cases/{case_id}/respond
```